Working from `services/search` inside a large repository, Hana sees that the output style defined at the top of the repository is available, while the hook defined in the top-level `.claude/settings.json` never fires. She suspects a broken hook.

The hook is probably fine, since Claude Code searches for the two things differently. Output styles are discovered in the current working directory and its parents, in the user directory `~/.claude/`, and in managed settings. Hooks and the other `.claude/settings.json` keys come from the `.claude/` folder of the current working directory only, with no fallback to parent directories, together with the user's `~/.claude/settings.json` and managed settings.

Hana can start Claude Code from the top of the repository, where that `.claude/` folder lives. Placing the hook in `services/search/.claude/settings.json` or in `~/.claude/settings.json` also puts it in a location that her session loads.